While setting up automated pull request checks for his robotics company's Claude Team plan, Owen reaches the list of repositories and can't find the firmware repo, though the others are there. His GitHub administrator also asks what access was just granted.

Both answers concern the Claude GitHub App, which is installed to the GitHub organization during setup of Code Review for Claude Code. The app requests read and write permissions for contents, issues, and pull requests. If a repository doesn't appear when choosing which ones to enable for Code Review, the thing to confirm is that the app was given access to that repository during installation. Owen should check this for the firmware repo. Code Review is available on Team and Enterprise plans, except for organizations with zero data retention enabled.